A translation tool for product manuals calls Claude from a legacy Node.js job, and the team would rather not rewrite it for streaming yet. The job sets `max_tokens` to 25,000, and the Anthropic TypeScript SDK throws an `AnthropicError` without sending anything. The SDK does this for non-streaming Messages requests with `max_tokens` above 21,333, which it estimates at over 10 minutes.

Streaming is the recommended fix, but two others exist. The first is to lower `max_tokens` to 21,333 or less. The second is to set a `timeout`: any value, on the client or on the request, turns off the check. That choice is meant only for cases where neither streaming nor a lower `max_tokens` is possible.

```typescript
await client.messages.create(
  {
    max_tokens: 25000,
    messages: [{ role: "user", content: "Translate this manual." }],
    model: "claude-opus-5-6"
  },
  { timeout: 20 * 60 * 1000 } // milliseconds
);
```

If the translated manuals fit within 21,333 tokens, the team should lower the limit.